Kwame maintains a data pipeline written largely by an AI agent. He would like a second agent to check the output, but he has seen details get garbled whenever agents hand work to each other.

Checking is a case where that worry mostly falls away. Anthropic's article "Building multi-agent systems: When and how to use them" describes the verification subagent, a dedicated agent whose sole responsibility is testing or validating the main agent's work, and says the pattern consistently works well across domains. It sidesteps the "telephone game," the article's term for fidelity degrading at each handoff, because verification requires minimal context transfer by nature. A verifier can blackbox-test a system without the full history of how it was built.

Kwame can therefore add a checker that receives the pipeline's result and tests it, without replaying the main agent's history.